Replying within an existing conversation thread requires only one extra builder call compared with an ordinary message to everyone, as shown in the Windows Meeting SDK chat example of the partner-built Zoom plugin (anthropics/knowledge-work-plugins). The receiver stays 0, the type stays `SDKChatMessageType_To_All`, and the message is still produced by `Build()` and delivered with `SendChatMsgTo`. What attaches it to the thread, ahead of building, is `builder->SetThreadId(threadId)`.

```cpp
void sendThreadedReply(const wchar_t* threadId, const wchar_t* message) {
    if (!g_chatController) return;

    IChatMsgInfoBuilder* builder = g_chatController->GetChatMessageBuilder();
    if (!builder) return;

    builder->SetContent(message);
    builder->SetReceiver(0);
    builder->SetMessageType(SDKChatMessageType_To_All);
    builder->SetThreadId(threadId);  // Reply to existing thread

    IChatMsgInfo* msgInfo = builder->Build();
    if (msgInfo) {
        g_chatController->SendChatMsgTo(msgInfo);
    }
}
```